A mobile-app agency uses Claude in four places: engineers work in Claude Code, designers chat on claude.ai, a release agent runs on Claude Managed Agents, and a client-facing bot calls the Messages API directly. The technical director has one afternoon to audit for 400 errors before adopting Claude Fable 5.2.

The afternoon should go to the bot. Claude Fable 5.2 runs a prefix check that fails when thinking blocks are sent back after `system`, `tools`, or earlier messages changed mid-conversation. Where Claude Code, claude.ai, Claude Managed Agents, or the Claude Agent SDK manages the conversation history, this check demands no change. The bot assembles its own `messages` array, so its code needs a review of what happens between requests. The director looks for any place that alters the system prompt, the tools, or the history and then returns earlier thinking.